A server-side error with a status of 500 or higher does not reach Python application code on its first occurrence when the call goes through the Anthropic Python SDK with default settings. The SDK sends the Claude API request again by itself. It treats connection errors and the statuses 408, 409 and 429 the same way. This behavior is the SDK's auto-retry, and it spaces out the attempts with exponential backoff, meaning progressively longer waits.